**When Claude Desktop signs users in to our IdP for Vertex, does it open a browser? And what redirect address do I register?**

By default it uses the system browser. In Claude Desktop on 3P, Workforce Identity means signing in at your own identity provider (IdP) followed by a GCP STS exchange, and the enum `inferenceVertexWorkforceAuthFlow` ("Workforce Identity sign-in flow", since 1.25927.0) decides how that sign-in runs. It accepts `browser`, the default, or `broker`, the operating system's Microsoft Entra broker.

For `browser`, register this redirect URI with your IdP:

```
http://127.0.0.1:<port>/callback
```

With Entra, register it without a port: `http://127.0.0.1/callback`. The `broker` option requires Microsoft Entra ID and does not work on Linux.